Firewall rules that don't line up with the tunnel stack's outbound connections are what to suspect when a Claude Enterprise MCP tunnel client can't resolve names or open TCP connections. A failed TLS check leads to the same suspect, unless your network has a forward proxy that intercepts TLS. That case has its own remedy, the one for `certificate signed by unknown authority`. All three results come from the tunnel client's `doctor` command.